**Why can't anyone give me a plain "yes, computer use is supported"?**

*Sorry if this is basic. One person on my team says Claude's computer use tool is beta, another says it isn't. Who's right?*

Both can be right, because the status depends on two things: the model and the platform. The computer use tool, which gives Claude screenshot, mouse and keyboard control of a desktop, is either available or in beta on select models, and every platform has its own model list.

On the Claude API, for instance, it is available with Claude Opus 5.5 and in beta with Claude Opus 4.7. Platform matters just as much: Claude Opus 4.6 is in beta on Amazon Bedrock (bedrock-runtime) but isn't listed on Amazon Bedrock. Settle the argument by naming the exact model and platform pair you plan to run.